Sometimes a program must send its Claude Platform on AWS requests to one particular workspace whatever `ANTHROPIC_AWS_WORKSPACE_ID` contains. Supplying the ID while creating the beta SDK client achieves that, since the passed value overrides the variable. The name to use depends on the language:

| SDK | Name |
| --- | --- |
| C# | `AwsClientOptions.WorkspaceId` |
| Go | `WorkspaceID` |
| Java | `.workspaceId()` |
| Python | `workspace_id` |
| Rust | `.workspace_id()` |
| TypeScript, PHP | `workspaceId` |